You can build an interactive learning tool in many rounds without writing a complete specification at the outset. If the opening prompt asked for warm colors and serif headings, those requirements still hold ten iterations later, along with the technical constraints and each adjustment since. The reason is that Claude carries design decisions and technical context across an extended conversation, which makes long sessions compound rather than drift.